"Has this happened before?" gets answered at the moment of detection or not at all, because that is the one time anyone is paying attention to the particular part and defect. This argument is why the search for earlier occurrences is tied to the creation of the nonconformance report (NCR) in `ncr-writeup`, a skill in Anthropic's Claude for Manufacturing plugin. Claude is told to carry out that recurrence search at creation, not on request.